**I spotted `www.google.com` among the hosts Claude Desktop reaches in our Claude for Government pilot. Will the app break if we block it?**

The app keeps running. `www.google.com` and `www.claudeusercontent.com` are among the hosts listed under Non-essential services in Claude Desktop's Required egress paths list. Claude Desktop reaches those hosts for three things: connector icons, the artifact preview frame, and the interactive widgets that some connectors display. If traffic to them is blocked, the app runs without icons, previews and widgets. To keep those features, allow the full set of hosts under Non-essential services, since the two named here are only part of that list.